Why might Claude requests for a single end customer be refused when the identifier on them is well formed? One possible cause lies with that customer's user profile, the profile whose ID the requests carry. Claude Models on Google Cloud (Google managed) and Amazon Bedrock are both able to refuse requests for a user profile under an open restriction or ban. This is a separate matter from a malformed ID, which these platforms reject with a `400` (on Amazon Bedrock, on requests that can carry a user profile ID).